A reviewer new to the Anthropic SDK for Go notices that a function uses data from the server without verifying it first. His habit from other projects is to comment, "Add a check here to be safe."

The `REVIEW.md` of anthropics/anthropic-sdk-go tells him to leave that comment unwritten. Reviewers should not report a missing runtime check of an API response, a missing runtime type check of input the caller's types cover, or missing client-side validation, and they should not suggest one as an idiom or for robustness. Two exceptions remain: a value that decides a security or permission question, and reading into an error body that may not be an object, where that read would otherwise throw, though the fields read still pass through as-is.

Reviewers also don't report what an application can do to its own process, credentials or telemetry.